**Reading a Claude Code conversation in your own editor**

If you would rather go through a Claude Code conversation in a text editor than in the terminal interface, fullscreen rendering (currently a research preview) can send it there. The content is saved to a temporary file, which is then opened with the program set in your `$VISUAL` or `$EDITOR` environment variable. The sequence is two keystrokes: `Ctrl+o` to switch from the prompt into transcript mode, followed by `v`.